Scoping an AWS KMS customer-managed encryption key (CMEK) to one Anthropic Workspace's encryption compartment is done in the KMS key-policy condition, provided the key isn't bound to a user profile. The value that goes into that condition is the Workspace's `compartment_id`, which the Anthropic Terraform provider exposes through `items` in the `anthropic_beta_workspaces` data source. Keys on GCP or Azure need no such reference, because there Anthropic applies the compartment binding on its own.